A print-on-demand service is trialling different model settings for its order-review team without editing the stored agents. The developer passes new `model` settings when starting a session, and the request returns a 400 validation error, although the lead agent was saved without complaint.

Claude Managed Agents (beta) checks inference geography pins at two moments: when the agent is saved, and when a `model` override at session creation changes any pin. The pin is `model.inference_geo`, and the coordinator and all of its roster members (the agents it delegates to) must share one value or all be unset.

Overrides passed through `agent_with_overrides` apply to the coordinator and its `self` copies, while roster agents referenced by ID keep their own configuration. An override that adds or alters the coordinator's pin therefore leaves it out of step with its helpers. The fix is an override that keeps every pin matching, or every pin unset.